A developer at a tool-lending library worries that a routine bug-fix update could quietly change which revision of the Claude API the PHP catalog assistant speaks. She considers freezing the package at one exact release.

The Anthropic PHP SDK ties that choice to its major version, the first number in a release such as 1.0.0. Each request to the Claude API uses an API version, and the SDK uses the one that was current when the installed major version was released. Updates within the same major version leave the API version where it is.

Moving to a new API version happens by upgrading to a new major version of the SDK. Version 1.0.0, for example, is the first to use `2026-10-21`. For her concern, constraining the dependency to one major version is enough.